**MCP App or regular web app**

MCP Apps, interactive interfaces rendered inside a Model Context Protocol (MCP) host's chat, offer four properties that a separate page can't match: context preservation, bidirectional data flow, integration with the host's capabilities, and the security guarantees of a sandbox. When a use case gains nothing from these properties, a regular web app might be simpler. When the goal is tight integration with the conversation that the user is having with a large language model (LLM), an MCP App is a much better tool.